Ahead of Mother's Day, a florist's ordering agent lowered a standing tulip order in its notes. The `edit` call came back successful, so the developer's dashboard marked the change as final. An hour later the note showed a number that another session had written.

In a Claude Managed Agents self-hosted sandbox (beta), `write` and `edit` change only the local copy of a memory store's files, and the worker uploads changes later. Success describes that local step. For a store attached with `access: "read_write"`, if the same memory also changed in the store since the previous sync, the worker overwrites the edited file with the store's version. Had the agent deleted the file instead, the worker would have written the store's version back. Either way the agent's work is lost, so the dashboard should not treat a successful call as proof of storage. The worker's log carries a warning.